**Building a host inventory to move an agent off `unrestricted` networking**

Moving a Claude Managed Agents (beta) cloud environment to `limited` networking means naming the hosts that the agent's sandbox may reach. Sort the agent's traffic into groups and translate each one into a setting.

**Tooling.** Check first what is already there, as cloud sandboxes ship with common language runtimes, databases and command-line tools. If the agent still installs packages, set `allow_package_managers` to `true`, which opens a set of public package registries and code hosts.

**Services called from scripts.** Put each hostname in `allowed_hosts`. An agent that calls one API and installs packages needs this `networking` value:

```json
{
  "type": "limited",
  "allowed_hosts": ["api.example.com"],
  "allow_package_managers": true
}
```

**Sites read through `web_search` and `web_fetch`.** These go in `allowed_hosts` too, because under `limited` networking the list governs those tools. To make `web_search` search them, repeat them in its `allowed_domains`. Every host added for the tools is opened to sandbox code as well.

**The Claude API.** Sandbox code can call it when `allowed_hosts` gives access to `api.anthropic.com`. Some of these calls are rejected, based on the call's action and the organization that owns its key; before December 14, 2026, fewer are rejected. The agent itself should not be given a Claude API key or access token.

**Sites unknown in advance.** Only this group justifies `unrestricted`. If it applies, leave secrets and sensitive files out of the sandbox, supply only the credentials the task requires, and consider `always_ask` or `auto` as the `bash` tool's permission policy, along with watching the session's events.